**How do I see what TRES Finance really pushed to our ERP, as opposed to what it was going to push?**

Export the ERP Post-Sync report, API type `POST_SYNC_JOURNAL`, from the ERP Reports category. The report catalog of the tres-report-advisor skill in the TRES Finance plugin for Claude Code says to use it to verify what TRES actually sent to the ERP. Its counterpart, ERP Pre-Sync, is the preview before sync. Post-Sync is a compact export with one tab, raw_data, holding 8 columns. The key columns listed are TX Hash, Date, Debit/Credit Account, Amount, Sync Status, ERP Document Number and Error Message.